The team behind an apartment-building package-room portal is stuck. Adding Claude account login seems to mean loosening the session cookie, which the senior developer set to `Strict` and refuses to change.

Sign in with Claude (beta) doesn't force that choice. At the start of each sign-in, your back end stores three random values with the browser session: `state`, `nonce`, and the PKCE code verifier. Some cookie ties those values to the browser, and it must arrive when `auth.claude.com` redirects the resident back to your site. For that reason it needs `SameSite=Lax`.

The requirement covers only that cookie, and it can be a cookie of its own. The portal can issue a second cookie with `SameSite=Lax` for the sign-in values and leave the main session cookie at `Strict`.